The Anthropic account team is the contact when a customer's Enterprise Frontier Safeguards (EFS) feature, `storage` for example, stays `inactive` and the reason isn't a mark made while the platform had only the zero data retention (ZDR) terms. A platform on Claude Platform that has no account team contacts the Anthropic sales team instead, at https://claude.com/contact-sales.